**My plan was to have a webhook kick off the `ant` CLI worker whenever a Claude Managed Agents session begins running. Is that a supported setup?**

No. For self-hosted Managed Agents (beta), webhook triggering is a capability of the SDK workers in Python, TypeScript, and Go. The `ant` CLI worker doesn't support it and claims work through always-on polling.

If you move to an SDK worker, the event to listen for is `session.status_run_started`. That event wakes your handler, and the handler then starts polling the queue for work. You avoid keeping a poller running while nothing is happening, with one requirement attached: Anthropic must be able to reach your webhook endpoint. If you'd rather stay on the CLI, run it as a long-lived process that polls continuously.